A freelance developer hops between client repositories in one Claude Code session and sometimes launches straight into a separate working copy of a repository. He needs to predict which folder his automatic scripts will be loaded from in each case.

The answer lies in how `${CLAUDE_PROJECT_DIR}` resolves in Claude Code hooks, the handlers that run automatically at lifecycle events. This placeholder is the directory the session started in. When he launches with the `--worktree` flag, that starting directory is the worktree, so the placeholder points there.

One exception depends on the version. On Claude Code v2.1.345 or later, once he runs `/cd` to change directories, command hooks that are defined only in the new directory's settings receive that new directory as `${CLAUDE_PROJECT_DIR}`. A second client's own hooks therefore find the scripts in that client's folder.